A deployment agent for an online bookstore freezes partway through a release. The logs show that the last command was waiting for a password, and nothing has come back since.

The session behind the Claude bash tool cannot handle interactive programs. That rules out `vim`, `less`, password prompts and every other command that waits for input on stdin. Such a command never completes, so it blocks the session indefinitely unless the application steps in.

The remedy is a deadline on every command. When it passes, the application kills the shell and everything that the command started, restarts the session, and reports the failure to Claude in a `tool_result` block with `is_error` set to `true`:

```json
{
  "type": "tool_result",
  "tool_use_id": "toolu_01A09q90qw90lq917835lq9",
  "content": "Error: command did not finish within 30 seconds",
  "is_error": true
}
```

For file edits, the text editor tool pairs well with bash.